Amira, the AI reading assessment and tutoring technology from Amira Learning, works by listening to students read aloud. Anthropic's case study on the company reports that Amira has listened to more than 10 billion words read aloud worldwide. The same case study lists, among the things Amira does with Claude's assistance, listening to and understanding students with any accent or dialect.